The founder of a device company is laying out a study timeline and needs to know whose sign-off comes before the trial: the FDA's, the IRB's, or both.

According to the IDE risk determination (Step 2A.4) in the clinical-trial-protocol skill from Anthropic's anthropics/healthcare repository, the answer depends on the risk finding made under 21 CFR 812.3(m). A Significant Risk (SR) determination requires two approvals: FDA IDE approval and IRB approval. A Non-Significant Risk (NSR) determination requires IRB approval only. IRB approval therefore appears in both cases, and the FDA's IDE approval is the added requirement for SR devices.

The founder cannot treat the skill's result as the sign-off itself. Its disclaimer states that it provides preliminary protocols and does not constitute official FDA or IRB determination or approval.